# Four MCP Server Types for Claude Code Plugins, Compared

Model Context Protocol (MCP) lets a Claude Code plugin expose an external service's capabilities as tools. The `mcp-integration` skill, part of the plugin-dev plugin in the GitHub repository anthropics/claude-plugins-official, recognizes four kinds of MCP server: stdio, SSE, HTTP and ws (WebSocket). Its quick reference distinguishes them by transport, intended use and authentication method.

| Type | Transport | Best for | Authentication |
|---|---|---|---|
| stdio | Process | Local tools, custom servers | Environment variables |
| SSE | HTTP | Hosted services, cloud APIs | OAuth |
| HTTP | REST | API backends, token auth | Tokens |
| ws | WebSocket | Real-time, streaming | Tokens |

Only stdio has a process as its transport. Claude Code spawns the server as a child process, communicates with it over stdin and stdout, and terminates it on exit. Environment variables supply its credentials, and the skill rates it best for local tools and custom servers.

SSE, short for Server-Sent Events, is listed with HTTP as its transport. It is the one type that the quick reference pairs with OAuth, and it targets hosted services and cloud APIs.

The names invite one confusion. The server type called HTTP has REST in its transport column, while HTTP is the transport given for the SSE type. The HTTP type serves API backends and token authentication.

The ws type shares token authentication with the HTTP type but differs in transport and purpose: it runs over WebSocket and is meant for real-time and streaming work.

Grouped by credentials, the table yields three sets: environment variables for stdio, OAuth for SSE, and tokens for both HTTP and ws.